**Decide the rule while the scores are still unknown**

Timing matters when choosing which odd eval results to drop. For a Claude-powered app being improved over repeated eval rounds, the criterion should be fixed in advance of the scores it will be applied to. A sample criterion: the attempt finished, earned 0, and used far less wall-clock time and far fewer requests than the task normally needs at minimum. After the run, both versions of the numbers get reported, with and without the dropped attempts. This pre-registered criterion is the scrub predicate.